**I'm writing a loop over the Claude API's service account list. Do I just send `page=2`, `page=3` and so on?**

No, `page` isn't a page number on this endpoint. `GET /v1/organizations/service_accounts` (List Service Accounts) uses cursor pagination: the optional `page` query parameter takes an opaque string copied from the `next_page` field of a previous response. Opaque means you pass it back as received instead of parsing or building it.

Make the first request without `page`. Read `next_page` from the response, send that value as `page` in the following request, and repeat. When `next_page` is null, there are no more results and the loop should stop. Authenticate each call with an `org:admin`-scoped OAuth access token; Admin API keys are not accepted.